**Is the inference location a header, a client option, or a request parameter on Claude Platform on AWS? I'm using Python, and I call both Claude Opus 5.6 and Claude Haiku 4.5.**

It's a request parameter named `inference_geo`, passed with each call:

```python
from anthropic import AnthropicAWS

client = AnthropicAWS()
message = client.messages.create(
    model="claude-opus-5-6",
    max_tokens=1024,
    inference_geo="us",
    messages=[{"role": "user", "content": "Hello!"}],
)
print(message)
```

Here `"us"` keeps inference within US data centers at a 1.1x pricing multiplier. Don't add the parameter to every call blindly. Only Claude 4.6 and later models support it, and a request that includes `inference_geo` on an earlier model, such as Claude Haiku 4.5, returns a 400 error.